**My long Claude Code session is stuck on `prompt token count of N exceeds the limit of M`. I thought it compacted by itself when things got too long. How do I rescue the conversation?**

That `400` is in your LLM gateway's own words. The gateway enforces a smaller context than the model's native window and rewrites the upstream error. When Claude Code doesn't recognize the rewritten text as a too-long error, it doesn't compact and retry automatically.

Recover the session by hand:

1. Run `/rewind`.
2. Select the prompt that first returned the error, and restore the conversation.
3. Clear the input.
4. Run `/compact`.

If `/compact` fails too, rewind further back. To prevent a repeat, set `CLAUDE_CODE_AUTO_COMPACT_WINDOW` to the gateway's limit (100,000 tokens at minimum) and `CLAUDE_CODE_MAX_OUTPUT_TOKENS` below the gateway model's output limit.